Reels average watch time and skip rate are among the Instagram figures a user can request in Claude, along with followers, reach, views and interactions. On the YouTube side, a user can ask for retention, search terms, traffic sources, subscribers, watch time, views and comments. Both sets of reports come from the marketplace connector named Windsor.ai for Social Media.